**Storage for a feature is separate from training use**

Data can sit with Anthropic because a Claude API feature needs it, and that fact alone does not make the data available for training models. A team that adopts a feature with storage requirements has its data retained to the extent technically necessary for that feature. Training use is governed by a separate commitment from Anthropic: retained data is never used for model training without the customer's express permission.